**Claude in our Slack channel can't call a public API. Where's the "allow internet" toggle?**

Claude Tag settings have no open-internet switch, and a channel's sandbox reaches only allowed hosts. For one public API, an Owner or a Claude Tag admin adds its hostname to an access bundle as a domain.

If the channel needs broad web access, an Owner pins an environment whose network access level is **Full access** on the scope. There is also allow-all egress, a domain entry of `*`. It admits requests that go through Agent Proxy to any host, but only on the ports and with the methods that it allows.